Two people with the same handwritten family recipe may want different results. One only needs the words typed out neatly, while the other wants something that still feels like the old card but is legible. Both can be requested from Claude. The first person asks for a clean, typed version, and the second asks for a formatted recipe card that keeps the vintage character and stays easy to read.